When the test cases for a Claude app are multi-turn conversations, the eval builder has to decide which part receives a grade. It could be just the last response, every assistant turn scored separately, or the whole trajectory. Unless turn-by-turn scores have been explicitly requested, the choice to fall back on is grading the conversation outcome.